**Q: I've always understood that a project's memory notes are visible only inside that project. Is that still true in Claude Desktop on third-party (3P)?**

Not in newer versions. In Claude Desktop 20.10192.0 or later, sessions outside a project can also read that project's memory notes by default. Sessions in the Claude tab that are inside the project both read and update the notes.

On disk, the notes are Markdown files in `local-agent-mode-sessions/.../spaces/<projectId>/memory/`, where `<projectId>` stands for the project's ID, so each such folder covers one project. The path is inside the application-data directory, for example `~/Library/Application Support/Claude-3p/` on macOS or `~/.config/Claude-3p/` on Linux.